**A billed request sent only to count tokens**

An operator may see Claude Code issue a billed model request whose purpose is to learn a token count. This can occur in a session that signed in with `/login`, or in a Claude Desktop session whose gateway policy includes `code` settings. The trigger is token counting returning a `501` status. The behavior belongs to the Claude apps gateway, the self-hosted gateway from Anthropic, so returning `501` there can carry a cost in those sessions.